**Q: My agent sometimes edits files in ways I don't want. Does the Python Claude Agent SDK have any kind of undo, or do I have to build backups myself?**

The SDK has a built-in feature for this, called file checkpointing. Version 0.1.15 of the Python Claude Agent SDK added it in two parts: the `enable_file_checkpointing` option in `ClaudeAgentOptions`, and the `rewind_files(user_message_id)` method on both `ClaudeSDKClient` and `Query`.

```python
from claude_agent_sdk import ClaudeAgentOptions

options = ClaudeAgentOptions(enable_file_checkpointing=True)
```

Calling `rewind_files(user_message_id)` reverts file changes made during the session back to a specific checkpoint, identified by a user message ID. It suits recovering from unwanted modifications, as in your case, and also exploring different approaches by trying one and rewinding before the next.